A nightly CI job at a podcast-hosting company lists the organization's workspaces. Its shell script reads a secret from a custom variable and splices it into each request, and the maintainer wants to switch to official tooling without passing credentials around in code.

When the Admin API arrived in the `ant` CLI and the Python, TypeScript, C#, Go, Java, PHP, and Ruby SDKs on August 26, 2026, they read the credential from the environment. The variable depends on the credential type:

```bash
# Admin API key
export ANTHROPIC_API_KEY="<admin-api-key>"

# or an org:admin OAuth token
export ANTHROPIC_AUTH_TOKEN="<oauth-token>"
```

The maintainer maps the CI secret to the matching variable and calls the SDK methods under `client.beta.organization`. One later change affects the choice: on January 7, 2027, API keys lost the ability, by default, to perform sensitive actions such as inviting members in a Claude Console organization, and an access token became the recommended credential for those.